Following a department reshuffle, Inès receives a freshly configured laptop and tries to load the zip of chats she saved from her previous one. The import refuses it with **That export was made in another organization. Choose an export made in this organization.**

An export and import in Claude Desktop on third-party (3P) requires both devices to be in the same organization. Her next step is to ask her administrator to check that the old and new devices are in the same organization.

A full export has two other requirements worth confirming at the same time: both devices need the same operating system (macOS, Windows, or Linux) and Claude Desktop 4.23118.0 or later. Inès keeps the old laptop until the move is finished, since her data stays there.